Speeding up audit prep and month-end close is the stated purpose of a plugin for Claude that covers accounting work ranging from journal entries and reconciliation through financial statements and variance analysis. That plugin is named Finance, and it appears in the Finance category of the Claude plugin marketplace at claude.com/marketplace/plugins/finance. Anthropic has verified the identity of its developer, which is why the listing shows the Verified developer tier.